**Amendment 1: the `BUG(port)` marker**

Amendment 1 of the run1-toml difference report, in Anthropic's code-migration-kit-with-claude-code repository, proposed an addition to rulebook section S0, the section that sets the "translating, not improving" posture. When the original code is itself defective, producing malformed output or crashing, the port would reproduce the defect bug-for-bug and mark the site:

```
BUG(port): <repro>
```

This would be a third greppable marker alongside TODO and PERF. Parity scenarios, which compare the port against the original, would assert the defective output, and fixes would ship only in a flagged post-parity patch.